**Reconnecting an MCP server from an Agent SDK application**

An application built on the Agent SDK can see an MCP (Model Context Protocol) server connection time out because the computer slept or its clock was moved forward during the attempt. The fix is to connect again in code while the machine stays awake. A Python application does this with `ClaudeSDKClient.reconnect_mcp_server()`, and a TypeScript application uses `reconnectMcpServer()`.